**Q: I'm mapping which Claude surfaces our upload screening reaches. Teams here use Cowork, Claude in Chrome and cloud sessions. Can I tick them all off?**

Leave them unticked. File checks (beta for Claude Enterprise) let your AI security server allow or deny uploads in chats and projects on claude.ai. These other products and screens aren't checked, or aren't always checked:

- Claude Code
- Cowork
- cloud sessions, including a chat that continues as one
- the new version of projects
- the Files API
- Claude Tag
- Claude in Chrome

One narrow case is covered: project documents that Claude Code or Cowork on a member's computer writes while signed in with the member's account.